**Decision guide: getting a user's direction to Claude in the Claude Agent SDK**

The `canUseTool` callback (`can_use_tool` in Python) is where an Agent SDK application receives Claude's approval requests and questions. The right way to pass the user's wishes along depends on what arrived and on how far the user wants to move Claude.

Start by separating the two kinds of request on the tool name. In this TypeScript callback, both handler functions are your own implementation:

```typescript
canUseTool: async (toolName, input) => {
  if (toolName === "AskUserQuestion") {
    return handleClarifyingQuestions(input);
  }
  return promptForApproval(toolName, input);
};
```

**Claude asked a question and one of its options fits.** An `AskUserQuestion` call means that the task has several valid approaches and Claude needs more direction. Its input carries multiple-choice questions. Display them and return the label that the user selected in an `answers` object.

**Claude asked a question and the user wants to type a reply.** If your application supports free-text input, put the user's custom text in `answers` as the value for that question, in place of an option label.

**Claude requested a tool and the user wants a nudge.** Deny the call and include guidance in the message, such as a request to archive files instead of deleting them. Claude reads the message and decides how to proceed.

**Claude requested a tool and the user wants a different direction altogether.** Use streaming input to send Claude a new instruction directly. This bypasses the current tool request and gives Claude entirely new instructions to follow.